A brand enforcement lawyer's firm normally sends firm letters, but one client has asked for a softer touch on a single dispute. She wants that recorded without changing how the whole practice operates. In the ip-legal plugin of Anthropic's claude-for-legal repository, the matter-workspace skill gives `matter.md` a section called "Matter-specific overrides" for any deviation from the practice-level posture that applies to that matter and no other.

The template's own illustrations show the form:

```markdown
- [e.g., "Enforcement posture: measured here even though house default is aggressive — counterparty is a key channel partner."]
- [e.g., "Approval for assertion: extra sign-off from marketing required before any letter goes out."]
- [e.g., "Clean-team: matter files not readable even with cross-matter context on."]
```

These are examples, so she writes her own line in the same style, and the firm-wide posture stays untouched.